**What do I need set up before running the Claude Cookbook notebook on Managed Agents prompt versioning and rollback? My machine has an older `anthropic` 1.x-or-earlier install.**

That install needs upgrading. The tutorial, published April 7, 2026, requires Python 3.11+, `anthropic>=2.0.0` and an Anthropic API key. Its setup cell installs the packages:

```python
%pip install -q "anthropic>=2.0.0" python-dotenv
```

Set the key as `ANTHROPIC_API_KEY`, either in your environment or in a `.env` file, or the notebook raises a `RuntimeError`. It also needs the labelled support-ticket fixture at `example_data/prompt_versioning_and_rollback/support_tickets.jsonl`. The model defaults to `claude-sonnet-5-5`, and the `COOKBOOK_MODEL` environment variable overrides it:

```python
MODEL = os.environ.get("COOKBOOK_MODEL", "claude-sonnet-5-5")
```